**Decision guide: where should a Claude agent run?**

Two questions settle most hosting choices for an agent built on Claude. The advice below follows the Claude Cookbook notebook "Hosting your agent" (May 22, 2026), which deploys a Python agent built with the Claude Agent SDK.

**Question 1: Claude Managed Agents or the Claude Agent SDK?**

If the product is a chat experience for customers, evaluate Claude Managed Agents first. Hosting, sessions and a UI are included out of the box, so most self-hosting work disappears.

Choose the Claude Agent SDK when programmatic control is the requirement. Four situations qualify:

- The agent is batch-shaped or job-shaped.
- The agent is an internal tool.
- The agent is embedded in your own backend.
- The environment is regulated and you have to own the infrastructure.

**Question 2: for an Agent SDK agent, which host?**

| Tier | Host | Where it runs | Choose it for |
|---|---|---|---|
| 1 | Docker | Your machine or a single VM | The dev loop, internal tools, single-tenant use |
| 2 | Modal | Managed serverless | A URL and scale-to-zero with no infrastructure to manage |
| 3 | Kubernetes | Your own cluster | Multi-tenant deployments, regulated environments, full control |

A developer iterating on an agent, or a team sharing one internal tool, is served by Docker on one VM. Someone who wants to hand a teammate a URL without operating servers fits Modal. A deployment that serves several tenants belongs on Kubernetes, in a cluster that the team operates itself.

Two situations appear under both questions. An internal tool points to the Agent SDK and then to Docker, while a regulated environment points to the Agent SDK and then to Kubernetes.